# Timeline of a `/math-proof:siege` run

`/math-proof:siege` is the multi-agent skill in Anthropic's math-proof plugin for Claude Code. A run lasts for hours and passes through the stages below.

**Launch.** The user's session takes on a coordinating part only. It does no mathematics and instead runs rounds of sub-agents, each of which begins fresh.

**Every round.** A sub-agent called the judge poses a few self-contained questions. Independent workers answer them in parallel, and the judge updates its ledger of proved, refuted and open items. Anyone watching can open `state.md` in the run folder to see the current round.

**If the opening rounds fall short.** Later rounds grow larger. More workers are sent out per round, and most of them attack the one step that the proof still lacks.

**When a complete argument appears.** A worker's answer containing a full proof or disproof of the judge's goal is handed to two more workers, who check that exact text line by line. The judge concludes only after that check.

**If the judge aims higher.** Having proved its goal, the judge may pursue a stronger one. The result already proved is then copied to `result-so-far.md`.

**If the run is interrupted.** An error, a closed terminal, a usage limit or Ctrl-C can stop it at any stage. The way back is to enter the same `/math-proof:…` line again in the same directory. A free-form message is the wrong move, because repeating the command is what reloads the skill's instructions and permissions. The run then carries on from its folder under the settings it started with.

**Finish.** The run ends with `proof.md`, whose Status section states plainly which claims are proved and which are not.